An engineering manager has to pick an AI model for a long coding project, and the published leaderboards do not tell him which one will hold up on his work. LG CNS faced that choice and tested multiple models before selecting Claude. It started from the position that public benchmarks are useful only as a reference point. The criterion that mattered most was task completion, meaning whether the model finishes what it was asked to do. To judge that, the LG CNS team evaluated four things: planning capability, to-do sequencing, tool-calling behavior, and what happened when a model hit an error. On the last point, the question was whether the model could find an alternative path or simply stalled.